When Claude summarizes a supplier agreement, a purchasing assistant skims the result for obvious mistakes and sends it on. She wonders whether experienced users do more.

According to Anthropic's Education Report "How people check Claude's work," many of them did. Among 129 Claude Academy participants, the most commonly reported practice was verifying Claude's output against something external: source documents, official docs, their own data, another person, or another AI. That was described by 51% of those interviewed, and 10% of the checkers combined several independent checks. A read-through with no external validation was the minority practice, especially on technical tasks. These figures describe only this sample of mostly daily users.

To follow the common practice, the assistant can compare the summary with the agreement itself, and add a colleague's review as a second, independent check.